**Claude Tag commands in Slack Connect channels**

A Slack Connect channel is a channel shared with another company, and Claude Tag limits its commands there. Only five work: `!help`, `!mute`, `!unmute`, `!restart`, and `!fast`. People from the other company have a narrower set and can use only `!help`. Commands such as `!configure`, `!status`, `!feedback`, `!fork`, and `!scheduled` do not work in these channels.